Reviewing month-end numbers, a controller finds two wallets with gaps. For one she wants a single fix, and for the other she wants a standing rule. The dashboard from the tres-recon-gaps skill, in the TRES Finance plugin for Claude Code, offers a button for each case.

Every row has two buttons side by side in its Actions column. "↳ Plug", drawn with a blue outline, copies a ready-to-paste prompt for a one-time plug. "⟳ Auto-fill", drawn with a purple outline, copies a ready-to-paste prompt for a gap-fill rule. The controller clicks Plug on the first wallet's row and Auto-fill on the second. Neither button changes anything by itself: each only copies a prompt, and Claude carries out the work once she pastes that prompt into the chat.